Laborious manual searches were once how reviewers at Brian Impact Foundation gathered information on every prospective fellow. They now see it in a custom web app designed so that everything about a candidate or applicant is easy to go through, a shift project director Soomin Syd Kim called "really huge in terms of improving efficiency in resource allocation." The information in the app comes from the foundation's Claude-powered platform, the Benevolence Enhancing Expert System (BEES).